Context awareness and the memory tool work well as a pair on Claude Platform when a task has to cross from one context window into the next. Context awareness is a model's tracking of its remaining context window during a conversation, and only Claude Sonnet 4.5 and Claude Haiku 4.5 have it. Claude Sonnet 4.5 is retired on Anthropic-operated platforms, with partner-operated platforms following their own schedules.